A small game studio has Claude on the Team plan, and its co-founder Mateo is an Owner. He has heard that he can restrict which GitHub accounts get connected for Claude Code on the web, but he has changed no settings. He wonders whether the restriction already applies and where he would find it.

It does not apply yet, because the setting is off by default. Anthropic announced the setting on December 1, 2026, for Owners on Team and Enterprise plans. It limits which GitHub organizations and personal accounts can be linked to a Claude organization.

To turn it on, Mateo goes to Organization settings > Git providers. He can then choose the GitHub organizations and personal accounts to allow, and only those get linked for Claude Code on the web. The Claude Code release notes give more details.